A translation agent talks to several sites but holds one paid key, meant for a single glossary API. The developer wants to be sure that the key never travels to any of the other sites.

Claude Managed Agents (beta) handles this with the `networking` setting on the vault's environment variable credential. Sandbox code holds only a placeholder, and this setting decides which hosts receive the real secret in outgoing HTTPS requests. The developer sets it to `limited` and lists the exact glossary host.

Three kinds of entry should stay off that list: wildcards, shared-hosting domains, and hosts that echo request headers. Responses come back to the sandbox unredacted, so a host that returns the key exposes it.

With `unrestricted`, the real secret is swapped into requests to any host that the environment lets the sandbox reach, including the agent's other sites.